**Who Does What: Study Roles Compared in the Clinical Trial Protocol Skill**

Step 4 of Anthropic's clinical-trial-protocol skill, "Clinical Protocol Operations and Statistics" (`references/04-protocol-operations.md` in the anthropics/life-sciences repository), budgets about 40 lines for protocol Section 10.5, Key Roles and Study Governance. The neighbouring subsections get about 30 lines (10.4, Future Use of Stored Specimens and Data) and 50 lines (10.6, Safety Oversight). The skill assigns duties as follows.

| Role | Duties |
|---|---|
| Sponsor | Overall oversight; regulatory submissions (investigational drug or device applications, IND/IDE; safety and annual reports; amendments); funding; monitoring and quality assurance; data management (electronic case report form, database); safety reporting; study supplies; site support; closeout (final report, results posting, archiving) |
| Principal Investigator (PI) | Conduct per protocol; compliance with 21 CFR 50, 56, 312/812 and ICH-GCP; institutional review board (IRB) submissions; informed consent; participant safety and adverse event management; serious adverse event (SAE) reports to the sponsor within 24 hours and to the IRB per its timeline; data accuracy; staff supervision and training; supplies accountability; deviation reporting; availability for FDA inspections |
| Medical monitor, if applicable | Safety oversight; SAE review and causality; dosing decisions; protocol questions; help with safety reports; emergency unblinding authority; stopping rule evaluation when there is no data and safety monitoring board (DSMB) |
| Biostatistician | Statistical analysis plan (SAP); sample size review and validation; randomization schedule; analyses, with interim analyses if planned; statistical sections; support for regulatory submissions |
| Steering committee, if applicable | Protocol design and amendments; study oversight; publication and authorship decisions |

The steering committee draws its members from several of these roles: the PI, the sponsor and the biostatistician sit on it alongside key opinion leaders (KOLs).